**Parallel execution of Claude Code hooks**

Hooks that match an event run in parallel when the event fires. Prompt hooks (`type: "prompt"`) and agent hooks (`type: "agent"`) have a cap: if more than 12 of the matching hooks are of those types, 12 run at once and the others start as running ones finish. A queued hook's `timeout`, the number of seconds before it is canceled, begins counting when that hook starts.